Claude Tag can run under its own scoped identities, and Anthropic's case study says this handling of access is what let Carvana deploy it everywhere. The online car retailer set up one connection to its cloud data warehouse, then added separate identities that give individual teams their own slice of the data. Alex Devkar, Carvana's SVP of Engineering and Analytics, said of these controls: "Previously, we would have had to build and maintain those protections ourselves."